A systems administrator at an accounting firm resets the assistant on a Windows PC by deleting its main data directory and the user's Claude files folder. Later, while browsing the profile, he notices similarly named folders, one with a date in its name, and wonders whether they belong to the same app.

They belong to Claude Desktop on third-party (3P). On Windows, a full reset covers these folders, if they exist, in addition to the application-data directory and `~/Claude/`:

- `%APPDATA%\Claude-3p\`
- Any folder in `%LOCALAPPDATA%` named `Claude-3p.` followed by a date

The dated folders are where Claude Setup kept the user's earlier data. A given PC may have neither kind, so his cleanup script should check for them and not assume that they're present. Deleting conversation history that exists only on the device is unrecoverable.